Some teams running Claude Managed Agents want an agent's web searches and page fetches to be approved before they happen. The `web_search` and `web_fetch` tools can be made subject to that requirement, so the agent searches or fetches only once approval is given. The feature that provides this control is called permission policies.